**If I change an ELA lesson built by `k12-lesson-plan-creation`, how do I tell which pieces it relies on?**

Check "If you adapt this lesson," the last section of the plan, placed after the exit ticket. Anthropic's skill uses it to name the 2–3 parts that the English language arts lesson depends on. Each part is named as a noun phrase and given a brief reason grounded in research: the Science of Reading for K–2 phonics, and text complexity for grades 3–12. The list includes the lesson's central representation or routine, along with a one-sentence explanation of why it matters.